A management consultant has a bullet-point outline for a client presentation. One client expects a PowerPoint file, and another works only in Google Slides. Before trying a new tool for the deck, she wants to see someone take an outline all the way to a file in the format she has to deliver.

Anthropic's webinar "Getting Started with Claude Design" includes that demonstration. Under the topic of how to go from brief to final export, it shows "a live workflow from outline to PowerPoint, Google Slides, or your tool of choice." The workflow in Claude Design begins where she is now, with an outline, and both of her clients' formats are named as destinations. A third client using different software would fall under the tool-of-choice option. The webinar is on demand, so she can watch the workflow before she starts the deck.